**Is pairing a low-effort coding model with an advisor worth trying, or is the gain marginal?**

It was large in at least one measurement. On DeepSWE, Datacurve's benchmark of long-horizon engineering tasks (arXiv:2607.07946, 2026), Anthropic ran Claude Sonnet 5 at low effort as the executor, meaning the model that does the task. With an advisor, a second model it could consult, that executor scored 23 points higher than it did alone.

Note how the test was built. The pairings ran twice each, on August 7, 2026. They did not use the Claude API's advisor tool: the consultations went through a client-side advisor loop, with identical accounting. Advisor tokens were metered per request.